**Q: I've covered stocks for years and customer concentration is always my first worry. Does the business model step in initiating-coverage check it?**

It does. Step 2 (Business Model Analysis) of the company research workflow in the initiating-coverage skill, from the equity-research plugin of Anthropic's anthropics/financial-services repository, looks at concentration in the top 10 customers. That check is part of understanding customer segments, which also covers enterprise vs. SMB (small and medium-sized business) vs. consumer buyers, the industries served and geographic distribution. Before that, the step maps revenue streams by asking what the company sells, how it is priced (subscription, transaction, license and so on), who pays and what typical deal sizes are.